Changing the Microsoft Purview label on a draft is usually reflected in the Claude for Outlook task pane right away, and when it is not, the user's next action in the pane makes Claude reread the label. Draft labels come from Outlook, whereas labels on received email are read through Microsoft Graph. If either kind of message has a label that the organization blocks with sensitivity label blocking (Enterprise plans), the pane displays "Claude is unavailable for this email".